**Creating the /counsel-spend-review skill in Claude Cowork**

`/counsel-spend-review` is a custom skill, a reusable version of an outside counsel review, that a user makes in Claude Cowork. When the review prompt is producing the wanted result, the user tells Claude their variance thresholds and talking-point format, then sends:

```
Make what we've done in this task so far into a skill called /counsel-spend-review.
```

Afterward the user should review the skill and save it if Claude hasn't already done so.